A `refusal` stop reason from the Claude API can arrive while a `tool_use` block is only partly written, which makes every tool call in that turn unfit to run. The related case is `end_turn` after a fallback, where the message may still include the call made by the model that refused. A streaming beta tool-runner loop in the TypeScript SDK exits on both before any tool executes.

```typescript
const message = await messageStream.finalMessage();
const hasToolUse = message.content.some((b) => b.type === "tool_use");
if (message.stop_reason === "refusal") break;
if (hasToolUse && message.stop_reason === "end_turn") break;
```